**Computer access**

Computer access is a setting in Organization settings on Claude Enterprise plans. Members can link their computers through the Claude desktop app so that Claude can work with local folders, local MCP servers, and applications. In the new unified Claude experience (Chat and Cowork unified), turning Computer access off means that web, mobile, and scheduled tasks can't use a member's linked computer.